**Test cases for a transcript viewer that shows what Claude Haiku 4.5 processes**

Suppose you are building an internal debugging tool that displays a Claude API conversation in two views: the history your client sent, and the history that Claude Haiku 4.5 works from under its default of keeping thinking only for the turn in progress. The viewer is for display, since the client doesn't need to remove thinking blocks before sending. These cases define correct output.

**Case A: a tool loop is still running.** The last user message is a `tool_result`, which doesn't end the turn. Expect both views to match, with every thinking block of that turn visible.

```text
User:      [text]
Assistant: [thinking 1] [tool_use]
User:      [tool_result]
```

**Case B: new user text follows an answer.** Append `Assistant: [thinking 2] [text]` and then `User: [text]`. Expect `[thinking 1] [tool_use]` to appear as `[tool_use]`, and `[thinking 2] [text]` to appear as `[text]`.

**Case C: several tool calls.** With a thinking block ahead of each of three tool calls and another ahead of the answer, a user message that isn't a tool result must hide all four. A viewer that hides only the most recent block fails.

**Case D: nothing else moves.** Compare the two views after stripping. The count and order of user and assistant messages must be equal, and each `tool_use`, `tool_result`, text block, and cache breakpoint must sit in the same message as before.

**Case E: cache annotation.** In cases B and C, mark the messages cache as missing from the position of thinking 1.

The expectations also hold for Claude Sonnet 4.5, Claude Opus 4.1, Claude Opus 4, and Claude Sonnet 4 where platforms still serve them.